**Supported input and output features for Claude via Google Cloud**

Vision (images), PDF support, the Files API and search results are among the input features of Claude Models on Google Cloud (Anthropic managed), Anthropic's Claude API reached through a Google Cloud project. For output, the offering supports citations, message streaming, and structured outputs with typed structured output helpers. Agent Skills are available in both forms, custom Skills and pre-built Agent Skills, and multilingual support is included. Which models support a given feature is stated in the Availability section of that feature's page.